**Briefing: teams, alerts, keys and token scopes in Sentry**

This briefing summarizes the administrative endpoints of the Sentry REST API as documented in the `sentry-api` skill of Anthropic's claude-tag-plugins repository. `{org}` and `{project}` stand for slugs.

**People.** Teams are listed or created at `/api/0/organizations/{org}/teams/`, with a POST body of `name` and `slug`. One team lives under a different prefix, `/api/0/teams/{org}/{team}/`, which has `members/` and `projects/` beneath it. Two organization-level lists cover individuals: `/api/0/organizations/{org}/members/` shows members with their roles, and `/api/0/organizations/{org}/users/` shows members with linked team info.

**Alerts.** Sentry has two types of alert rule. Issue alerts are rule-based and belong to a project, at `/api/0/projects/{org}/{project}/rules/`; their body has `conditions[]`, `filters[]`, `actions[]`, `frequency` and `actionMatch`. Metric alerts put a threshold on an aggregate and belong to the organization, at `/api/0/organizations/{org}/alert-rules/`; their body has `name`, `dataset`, `query`, `aggregate`, `timeWindow`, `thresholdType` and `triggers`, where each trigger holds `label`, `alertThreshold` and `actions`.

**Client keys.** A project's client keys, known as DSNs, are at `/api/0/projects/{org}/{project}/keys/`. Every key carries `dsn.public`, `dsn.secret` and `rateLimit`. A PUT to `keys/{key_id}/` changes `isActive` and the rate limit's `count` and `window`.

**Tokens.** Requests authenticate with a bearer token, and organization auth tokens can be scoped to specific permission sets. Common scopes are `org:read`, `project:read`, `project:write`, `event:read`, `event:write`, `member:read`, `alerts:read` and `alerts:write`.